**Incident note: a Claude Enterprise Owner lost admin access after a role change**

**What happened.** A Claude Enterprise organization wanted one Owner's connectors and models to follow custom roles, which the built-in Owner role skips. An administrator turned on Owner access (beta) for a custom role named "Platform Admin," then changed the Owner's role to "Custom." The person's Owner-level admin access disappeared.

**Cause.** The person was not yet in a group assigned to Platform Admin. Changing an Owner to "Custom" removes built-in Owner access, and the Owner access permission applies only to users who have the "Custom" role and belong to a group assigned to the role that carries it.

**Fix.** Add the person to a group assigned to Platform Admin. For later migrations, add the Owner to the group first and change the role second.

**What the person has afterward.** Owner access grants all the admin permissions of an Owner, at the level of the Owner role and not the Primary Owner role. Capabilities, connectors, and models stay governed by the custom roles assigned to the person's groups.

**A related mistake under directory sync.** Where roles come from directory sync with group mappings, the user's identity provider group should be mapped to "Custom" rather than Owner. Admin permissions from custom roles, which give access to areas like billing or privacy without the Owner role, apply only to "Custom" members. Anyone holding User, Admin, Owner, or Primary Owner keeps what that role grants.